The two Google Cloud offerings of Claude differ in which APIs they list for prompt caching. The Google managed one lists the Messages API alone, as do Microsoft Foundry, Amazon Bedrock, and Amazon Bedrock (bedrock-runtime). The Anthropic managed one belongs to a group with the Claude API and Claude Platform on AWS, and that group lists a second API next to the Messages API. That second API is Managed Agents, where prompt caching is in Beta and applies to all models.